**Why re-authorizing a claude.ai connector may not fix it in Claude Code**

Two things can be confused when a claude.ai connector fails in Claude Code: the token from your Claude Code login, and the authorization the connector holds in claude.ai. If claude.ai refuses the login token, repeating the connector's authorization changes nothing, since that authorization isn't what was refused. You can recognize this case in `/mcp`, where the connector is listed as `session token rejected` and the detail text says `claude.ai rejected the session token. Run /login, then reconnect.`